The skill orla-recipe-account-opening-pack belongs to the Orla Finance Ai Recipes plugin on the Claude marketplace. It checks a company's pack of documents in two situations: opening a business bank account, and a bank's periodic review. The skill works from the bank's own list, going through it item by item, and it also checks the issue dates and the expiry dates.